`StructuredOutputModelTrait`, from `Anthropic\Lib\Concerns`, pairs with the `StructuredOutputModel` interface from `Anthropic\Lib\Contracts` to make a class usable as a structured outputs schema in the Claude PHP SDK. Pass the class name under `format` in the `outputConfig` argument of `$client->messages->create()`. The SDK derives the JSON schema that Claude's reply follows from the class's PHP 8 property types, and transforms it.

```php
use Anthropic\Lib\Concerns\StructuredOutputModelTrait;
use Anthropic\Lib\Contracts\StructuredOutputModel;

class Ticket implements StructuredOutputModel
{
    use StructuredOutputModelTrait;

    public string $summary;
    public bool $urgent;
}

$message = $client->messages->create(
    maxTokens: 1024,
    messages: [['role' => 'user', 'content' => 'Summarize: checkout is down for everyone.']],
    model: 'claude-opus-5-6',
    outputConfig: ['format' => Ticket::class],
);
```